# Seeding a Memory Store and Attaching It to a Session (Python)

A memory store in Claude Managed Agents (public beta) is a workspace-scoped collection of small text documents that persists across sessions. This how-to fills a store with reference material and then gives a session access to it, using the Python SDK.

**Step 1: seed the store.** Seeding is optional and can happen before any session runs. Pass the store ID as the first positional argument, followed by `path` and `content`:

```python
store = client.beta.memory_stores.create(
    name="User Preferences",
    description="Per-user preferences and project context.",
)

client.beta.memory_stores.memories.create(
    store.id,
    path="/formatting_standards.md",
    content="All reports use GAAP formatting. Dates are ISO-8601...",
)
```

The call creates a memory, meaning one text file, at that path. When the path is already taken, the response is `409` with `memory_path_conflict_error`, and the error carries the `conflicting_memory_id` of the memory that is already there. The SDK sets the `agent-memory-2026-07-22` beta header on these calls automatically.

**Step 2: attach the store.** Add an entry to the session's `resources[]` array, the same array that holds `file` and `github_repository` resources:

```python
session = client.beta.sessions.create(
    agent=agent.id,
    environment_id=environment.id,
    resources=[
        {
            "type": "memory_store",
            "memory_store_id": store.id,
            "access": "read_write",
            "instructions": "User preferences and project context. Check before starting any task.",
        }
    ],
)
```

Here `agent` and `environment` are an existing agent and environment. Session creation is a session call, so it uses the `managed-agents-2026-04-01` header.

**Step 3: check the timing.** The store has to be listed when the session is created. It cannot be added afterward, because `sessions.resources.add()` does not accept the `memory_store` type. Create the store first, seed it if needed, and then create the session.